A retired teacher is planning to visit her grandson, but the dates may move. Before choosing between two rooms, she needs to know whether she could get her money back, what happens if she cancels, and whether a morning meal comes with the stay.

Those questions match what the Brek - Hotel Wholesale Booking plugin covers. According to its listing in the Claude marketplace, Brek helps travelers inspect property details, compare room offers, and review breakfast, refundability and cancellation terms. After adding the plugin to Claude from that listing, she can use it to look at the details of each hotel, compare the two room offers, and read the three kinds of terms that matter to her. Once she has chosen, the listing says that exact private prices, sign-in, payment and booking are completed securely on brek.com.